The `--add-dir` flag and the `/add-dir` command add a directory to Claude Code, and they bring that directory's subagents with it. Claude Code loads the added directory's `.claude/agents/` folder alongside your project subagents, which are the definitions in the current project's own `.claude/agents/`. Adding a directory isn't the only way to share subagents across projects: `~/.claude/agents/` or a plugin does it without `--add-dir`.